# Troubleshooting: a streamed preview never completes in a Managed Agents session

**Applies to:** Claude Managed Agents (beta Claude API), clients reading `GET /v1/sessions/{session_id}/events/stream` with `event_deltas[]` set.

**Symptom 1: partial text stays marked as "in progress".**
The `event_deltas[]` parameter adds `event_start` and `event_delta` previews that precede an event, and many clients close the preview only when the final event shows up. A model request that is cut short by an error or an interrupt never produces that final event. Close the preview on the request's terminal `span.model_request_end` as well. Its counterpart, `span.model_request_start`, appears when the agent initiates a model request, and the end span appears when the request completes.

**Symptom 2: the concatenated fragments differ from the finished message.**
Delivery of deltas is best-effort. Overwrite the assembled text with the content of the final event, which is complete.

**Symptom 3: the thinking panel is empty.**
No reasoning text is available to show there. The `agent.thinking` event tells you that the agent is moving forward through extended thinking, and it is a progress signal rather than a carrier of content. It has three fields: `type`, a unique `id`, and the date-time `processed_at`. Render an activity indicator for it instead of a text area.

**Symptom 4: an unfamiliar `agent.thread_context_compacted` event appears in the log.**
This event records that context compaction, meaning summarization, took place during the session. Problems in session execution have their own type, `BetaManagedAgentsSessionErrorEvent`.